Catching potential payroll errors before a run closes is the job of one feature aimed at payroll teams in the isolved People Cloud connector for Claude. The connector's Claude marketplace listing says this feature examines each payroll run in real time and readies fixes that an administrator must approve, with no change committed until someone signs off. The listing calls the feature The Guardian.